`anthropic-beta` is a header that a model gateway should forward whole in Claude API requests from a self-hosted Claude Managed Agents server, along with the `thinking.block_binding` request field. The two let models keep their earlier thinking. Under the `gateway` provider with `format: anthropic-messages`, confirm first that the gateway forwards both, because turns can fail otherwise. Then turn on this setting:

```yaml
inference:
  thinking_binding: true
```